Late one evening, a game developer tries to quiet Claude Code's alerts. She writes a script that runs on each one and returns `"continue": false` along with a `systemMessage` holding her own wording. Nothing changes, and she suspects a typo in her JSON.

Her JSON isn't the cause. The script is a `Notification` hook, the Claude Code hook that runs when a notification is sent, and this event can't block a notification or modify it. Claude Code discards the `systemMessage` and `continue` fields that such a hook returns. It does still emit the `terminalSequence` output field.

She can use the hook to react, for example by logging the `message` text or triggering her own alert script. How she is alerted is governed by the separate `preferredNotifChannel` setting, which includes `notifications_disabled`. Her `Notification` hook keeps running whatever that setting says.